Under the advisor strategy for Claude models, a smaller model runs the loop and escalates on demand, while a frontier model is consulted for plans and corrections. It fits serial work that is hard in spots. The typical example is a coding agent that takes many turns between a few real decisions. Frontier cost in this design scales with how often the executor, the smaller model doing the work, gets stuck.